**Q: New contributor here. My entry will sit under `claude-code/` in the playground repository. Does that mean I can put "Claude" in the name of my own folder too?**

No. The pre-flight checklist for anthropics/claude-code-playground (`_template/PREFLIGHT.md`) says that an entry's own name and its folder name must contain no Anthropic trademark, and it gives "Claude" as the example. Third-party trademarks and product names are barred from those names as well. The parent directory is treated differently: fixed parent directories, such as `claude-code/` or the model folder under `launch-demos/`, do not count. Your entry can therefore live under `claude-code/` without breaking the rule, as long as the name and folder that you choose for it are free of trademarks and third-party product names.